**If we revoke an employee's Claude sign-in, their Claude for Outlook history on the laptop gets deleted as if they had signed out, correct?**

No. When a Claude account sign-in in Claude for M365 is revoked, expires, or ends on a network failure, nothing is deleted at that point. The Claude for Outlook data, such as saved Outlook conversations and the writing style guide, stays in the device's storage until one of two events happens:

- The user signs out in Outlook, or in an Office app that shares its storage, and confirms.
- A different Claude account opens Claude for Outlook and selects "Delete and continue".

A dropped connection or an expired sign-in therefore does not trigger this deletion of a user's Outlook conversations.